**Q: Did CLAFTS really spread through Anthropic's sales team just from a Slack post and word of mouth?**

Largely, yes, by the account in Anthropic's June 5, 2026 article. CLAFTS (Claude Drafts) is Jared Sires's Gmail tool for drafting customer replies with the Claude API. Within 24 hours of Sires sharing it in Slack, others in the sales organization had started using it with similar results. John Albert, a BDR on the business development team who regularly worked past midnight emailing customers, helped co-build it. The rest of that team came on board once they saw their teammate getting hours back each day, and from there they did most of the evangelism themselves.